**Q: How do I stop a Bedrock agent from fetching links that users type into their messages? And can I filter those links with an `only` or `except` list?**

The setting is `user_input`, under `tools.agent_toolset_20260401.configs.web_fetch.url_sources` in the Anthropic Terraform provider's `anthropic_beta_bedrock_agent` resource. It sets whether URLs in the text of user messages may be fetched, and it has just two options: `all`, which is the default, and `none`.

```terraform
url_sources = {
  user_input = { none = {} }
}
```

No `only` or `except` list exists for `user_input`. Its sibling `server_tool_results` does accept those lists, in addition to `all` and `none`, to select which of the `web_search` and `web_fetch` tools' results contribute URLs.